Sixteen tools make up the list that lets Claude work with domains and with a Squarespace store's products, orders and contacts. Examples include `squarespace_search_domains` for domains, `squarespace_update_product` for products, `squarespace_get_order` for orders and `squarespace_create_contact` for contacts. The count also takes in `squarespace_list_store_pages` and `account_websites_list`. This tool list appears on the page for the Squarespace plugin in the Claude marketplace.